`drain`, `block_ms` and `auto_stop` shape how the Python work poller behaves when a webhook has woken a Claude Managed Agents self-hosted worker. With `drain=True`, iteration ends as soon as the queue is empty. With `block_ms=None`, polling is non-blocking. With `auto_stop=False`, the poller does not post its own stop signal, because `handle_item` force-stops each work item itself.

```python
client.beta.environments.work.poller(
    environment_id=environment_id,
    environment_key=environment_key,
    block_ms=None,
    reclaim_older_than_ms=2000,
    drain=True,
    auto_stop=False,
)
```